Linking each API route to the Zod schemas that describe its request and response is the job of one object in the Canopy project management app. An entry names the HTTP `method` and `path`, optionally a `body` or `query` schema, and a `response` schema:

```typescript
createProject: { method: 'POST', path: '/projects', body: CreateProjectSchema, response: ProjectSchema },
```

These entries make up the `endpoints` object, exported and declared `as const` in `shared/src/endpoints.ts`. The Canopy build plan (`prompts/canopy/BUILD_PLAN.md`, in the archived anthropics/riv2025-long-horizon-coding-agent-demo repository) presents that file as its endpoint route map.